`organization_id` is an optional query parameter of Get Plugin (`GET /v1/organizations/plugins/{plugin_id}`) in the Claude Plugins API, which serves Claude Enterprise organizations without HIPAA readiness enabled. With a `read:org_audit` or `read:compliance_org_data` key created for all of a parent organization's linked organizations, it names a child organization of that parent to read instead of the organization the key was created in. Its value is the organization's UUID or its `org_`-prefixed ID. The `read:compliance_org_data` scope is accepted only while the Compliance API is enabled.